An on-call engineer staring at a confusing chart does not want to open a separate chat window and describe from scratch what is on his screen. Grafana Assistant, the Claude-powered assistant from Grafana Labs, is placed to avoid that detour. It operates as a sidebar directly within the Grafana interface and provides contextual help wherever users work. According to Anthropic's Grafana case study, the assistant combines Claude's capabilities with Grafana-specific best practices and a deep understanding of observability workflows, meaning the work of querying, visualizing and investigating system data. The engineer can stay in the Grafana view he already has open and put his question to the sidebar in natural language.